**The Zoom plugin's `meetings.md` reference**

`partner-built/zoom-plugin/skills/rest-api/references/meetings.md` is a reference file in the partner-built Zoom plugin, which lives in Anthropic's GitHub repository anthropics/knowledge-work-plugins. Titled "Zoom Meetings API", it calls itself the "authoritative endpoint inventory for Meetings." The file says it mirrors the official Zoom API Hub OpenAPI document for that product area, and that its endpoint methods and paths are generated from that document's `paths` object.